**Q: First week with the Claude API, and people keep mentioning "beta headers." What are they for?**

A beta header gives you access to an experimental feature or a new model capability before it becomes part of the standard API on Claude Platform. Threshold compaction is a concrete case. That feature has the API summarize older conversation context automatically once a token threshold is reached, and it is in beta on select models, such as Claude Opus 5.5 and Claude Sonnet 5.5. To use it on the Messages API, you need the beta header `compact-2026-01-12`, alongside a `compact_20260112` edit in `context_management.edits`.